**Q: Our network team opened 443 outbound from the cluster. That covers everything for an MCP tunnel deployed with Helm, I assume?**

Port 443 is only half of it. The Anthropic Helm chart for MCP tunnels (research preview on Claude Platform) needs outbound connectivity from the cluster to two destinations:

| Destination | Port and protocol |
| --- | --- |
| `api.anthropic.com` | 443 TCP |
| Tunnel edge | 7844 TCP and UDP |

Ask for 7844 on both protocols. Beyond networking, you need a Kubernetes cluster that you can deploy to with `helm` and `kubectl`, and at least one MCP server that is running and reachable from the cluster. Those servers must answer at the addresses you list under `gateway.config.routes` in the chart's `values.yaml`.